**Estimating what prefix enforcement would remove**

Enforcing the beta Messages API's prefix check, which tests whether the conversation before a thinking block matches the one it was created in, leads to either removing a failing block or rejecting the request (`thinking.block_binding.prefix_mismatch_behavior`). A removal also takes the remaining consecutive thinking blocks of the same turn. On an unenforced request, blocks are judged one at a time, so the reported failures give a minimum and not the full set. Those reports are the `thinking_mismatch_allowed` entries in `input_transformations`, sent when the `thinking-binding-controls-2026-08-01` beta header is present.